**Your process restarted while the session was paused**

After a restart, a client has to work out which tool calls in a paused Claude Managed Agents (beta) session still need it. A call needs nothing if its session thread has terminated. The same goes for a call whose thread already contains an `agent.tool_result` or `user.custom_tool_result` that didn't come from you. The candidates to test this way are found on the most recent `session.status_idle` event, in `stop_reason.event_ids`, though that list can be incomplete if the session has async tools.